A biology graduate student wants to try Claude on field photographs from a Python notebook, but he doesn't know what to install or import first. The Claude Cookbook notebook "Best practices for using vision with Claude" (May 8, 2024) opens with a setup he can copy. It installs two packages, `anthropic` (the Anthropic Python SDK) and `IPython`:

```python
%pip install anthropic IPython
```

```python
import base64
from anthropic import Anthropic
from IPython.display import Image

client = Anthropic()
MODEL_NAME = "claude-opus-5-5"
```

Each piece has a job. The `base64` module encodes image files so they can be placed in a request. `Image` from `IPython.display` shows a picture in the notebook, as in `Image(filename="../images/best_practices/nine_dogs.jpg")`. The `client` object makes the calls through `client.messages.create`, and `MODEL_NAME` stores the model ID `claude-opus-5-5` once so that every later request can reuse it.